**How do I cap monthly spending for everyone in one team on Claude Enterprise?**

*We have a Marketing group set up, and I'd like each person in it to have a monthly ceiling. Where is that?*

Use a group spend limit, which is a per-user monthly limit assigned to a group. It exists only for Claude Enterprise organizations on usage-based billing. To add one:

1. Go to Organization settings > Usage.
2. Under Spend limits, select the "By group/tier" tab.
3. Click "+."
4. Select the group (Marketing, in your case) and add a custom limit.
5. Click "Add spend limit."

The amount you enter applies per user, so each member of Marketing gets that monthly limit.